The Zeeg plugin in the Claude marketplace contains one connector and three skills. The connector is named Zeeg and connects to `api.zeeg.me`. The skills are `agent-tuning`, which reviews a Zeeg AI phone agent's calls and suggests improvements; `booking-operations`, which handles Zeeg meetings; and `crm-hygiene`, which keeps the Zeeg CRM clean.